After years of search engines, Tom types clipped keywords into Claude, such as "frame wall hang," and assumes there is some special syntax he has not learned yet.

What a person types to Claude is called a prompt, and the best approach to writing one is to talk naturally and conversationally, the way one would with a coworker or a friend. Tom can simply write a full question: "How do I hang a picture frame in my room?" Prompts are not confined to small questions like that one. They can also be complex requests, including multi-step projects, analysis, creative writing, coding, or technical tasks. When Tom later wants help planning a whole room makeover in stages, he can describe the project to Claude in the same everyday voice, with the specifics included.